A law professor is preparing a seminar on how European privacy law gets enforced against American technology companies. She wants to know which national regulator to follow most closely, and how.

The reg-feed-watcher source catalog in Anthropic's claude-for-legal regulatory-legal plugin singles out Ireland's DPC. It describes the DPC as the lead data protection authority for most US tech firms and calls it a critical source for GDPR enforcement against US companies. The entry covers inquiries, decisions and guidance.

Following it takes some setup. The news page is HTML and needs no authentication:

```
https://www.dataprotection.ie/en/news-media/latest-news
```

No public RSS was located for that page in the catalog, whose URLs were verified as of May 2026. Given the regulator's importance, the catalog says the DPC is worth a change-detection or email subscription, so she would pick one of those two.